**Replacing the user's initials with a company logo in Claude Desktop on 3P**

A logo can take the place of the user's initials at the bottom left of the app and also appear in announcements. Pick the image in Setup, or write `data:image/png;base64,` followed by the file's base64 text, where line breaks do not matter. A URL will not work. Keep it within 1,024 pixels per side and 32,768 characters, roughly a 24 KB file, and expect cropping if it is not square. The key is `deploymentLogo`, a string from version 5.11492.0 that the Admin Console lacks; without it no logo shows.